**Q: Partway through EFS setup, the Verification Portal gave us a different organization for customer use. Which one do I carry on in? A colleague elsewhere handles PHI and wasn't offered another org at all.**

Continue in the organization that the portal created or linked for customer use. All remaining steps for offering Enterprise Frontier Safeguards (EFS) on Claude Platform, such as checking access and connecting a bucket, happen there. Your colleague's case is different. An organization that processes protected health information (PHI) doesn't get EFS, so when the portal offers no other organization, the company should stop and ask its account team.